**Briefing: the Menti plugin for Claude**

Menti is a plugin from Mentimeter, listed in the Claude marketplace at claude.com/marketplace/plugins/menti. Its purpose is stated in three words, "Make Mentimeter presentations", and the listing carries an "Add to Claude" link. Mentimeter says that Menti creates interactive presentations for free.

*How a presentation gets made.* The starting point is a description, in the user's own words, of what they want to ask an audience. According to Mentimeter, Menti takes that description and creates the right interactive slides. The company claims that an idea for an upcoming meeting can become a Menti in seconds, and it names town halls, workshops, lectures and classes as examples of where the result might be used.

*What the plugin exposes.* Eight tools, meaning named operations that the plugin provides, appear on the listing. Grouped by the verb that begins each name, they are:

| Verb | Tools |
|---|---|
| create | `create_presentation` |
| get | `get_presentation`, `get_presentation_results` |
| list | `list_presentations`, `list_themes` |
| modify | `modify_presentation`, `modify_presentation_settings` |
| show | `show_presentation_preview` |

Seven of the eight names refer to presentations, and the remaining one, `list_themes`, refers to themes. The two tools beginning with "modify" are named separately for a presentation and for a presentation's settings.

Mentimeter closes its description with the line "Turn presentations into conversations with Menti by Mentimeter."